`local-business-analyst` is the agent included in the Windsor.ai for Local Business plugin in the Claude marketplace. It is described as a local business analyst for Windsor.ai and is meant for multi-step work. That work can concern one local business or every location of a brand or agency client. An example is diagnosing a drop in calls, direction requests or views.